A nightly job at a small publishing house calls `claude -p` to tidy up changelog drafts. Devraj, who maintains it, wants the wrapper script to recognize a dead login and alert him, but he has only seen the wording from interactive sessions.

Claude Code words this failure differently in non-interactive mode (the `-p` flag) and in the Agent SDK. When the saved claude.ai login has expired and can't be renewed, the message starts like this:

```text
Failed to authenticate: OAuth session expired and could not be refreshed
```

The structured error code for it is `authentication_failed`, so Devraj has both the opening text and the code to look for. On Claude Code v2.1.318 or later, the message says `reached its time limit` instead when the login hit its time limit, which a text match has to allow for.